A fixed `band_pct` of 5% applies whenever the mean payment lag is ≤ 1 day, reflecting low variance and near-immediate settlement, and the usual division is skipped. The rule exists because the confidence band is otherwise calculated by dividing the standard deviation by the mean lag. For immediate-payment customers such as Square POS that mean can be 0, which yields an infinite band or a divide-by-zero error. Anthropic's Small Business plugin sets this out in its cash-flow-snapshot skill.